**Web search together with my own search results**

*Adding the web search tool to a Claude API request that already has `search_result` blocks. I currently run those without citations. Anything to change?*

Yes, turn citations on. When the web search tool, which gives Claude access to current web content with cited sources, is enabled in a request, every `search_result` block in that same request must have citations enabled. Ordinarily you may choose between all enabled and all disabled, but web search takes away the second option. Since citations on search results are off by default, add the field below to each block, whether it sits directly in a user message or comes back inside a tool result:

```json
"citations": { "enabled": true }
```